Argument order matters when Rust code builds a request for Claude on Amazon Bedrock's `bedrock-mantle` endpoint, because the token limit comes last, after the model ID and the messages. The reply's text then takes a single call, `message.text()`. The client that carries the request is assembled from the environment plus a region, using `ClientBuilder` in `anthropic::platforms::bedrock_mantle`.

```rust
use anthropic::{
    platforms::bedrock_mantle,
    types::messages::{MessageCreateParams, MessageParam},
};

let client = bedrock_mantle::ClientBuilder::from_env()
    .region("us-east-1")
    .build()?;

let question = MessageParam::user("Give me a haiku about rain.");
let params = MessageCreateParams::new("anthropic.claude-sonnet-5", [question], 1024);
let message = client.messages().create(params).await?;
println!("{}", message.text());
```